For Phase 2 or 3 drug studies under 21 CFR 312, the clinical-trial-protocol skill in Anthropic's anthropics/healthcare repository lists the IND (investigational new drug) requirements for protocol Section 10.6. The IND is submitted to FDA for a 30-day review, and the study may proceed if there is no hold. IRB approval and informed consent under 21 CFR 50 are needed. Safety reports are 15-day for unexpected related serious adverse events (SAEs) and 7-day for fatal or life-threatening ones. Annual reports cover safety, progress, amendments and investigator's brochure (IB) updates.